Every row of last night's job is marked as having worked, yet a few plant-nursery labels print with blank care instructions. The developer submits the label requests to Claude as a batch, asks for JSON through structured outputs (replies constrained by a schema), and imports any result whose type is `succeeded`.

That filter is too loose. Models later than Claude 5.5 can stop with `schema_enforcement_failed` in the rare case that a response doesn't match the schema, and in batch results such a response still has the result type `succeeded`. Its content can be empty, and its JSON can be cut short or absent.

The importer should read each response's `stop_reason` as well and parse JSON only when it is `end_turn`. A response marked `schema_enforcement_failed` gets discarded, and the request is sent again from the developer's own code.